# Troubleshooting Raw Audio Capture with the Zoom Video SDK on Windows

The raw audio capture guide in the Zoom plugin, part of Anthropic's knowledge-work-plugins repository, lists three common problems when capturing raw PCM (uncompressed) audio with the Zoom Video SDK on Windows. For each it gives one cause and one fix.

**Symptom: no audio callbacks arrive.** The guide's diagnosis is that audio is not connected. Connect it when the session is joined by calling `startAudio()` on the audio helper inside `onSessionJoin`:

```cpp
void onSessionJoin() override {
    sdk->getAudioHelper()->startAudio();
}
```

**Symptom: the captured audio is silent.** Either no one is speaking or every participant is muted. The recommended check is the `onUserAudioStatusChanged` callback, which is where the guide says to look for mute status.

**Symptom: FFmpeg is using the wrong sample rate.** This mistake comes from assuming 44100 Hz when the SDK's raw audio is 32000 Hz. Pass the correct rate on the command line:

```cmd
ffplay -ar 32000 ...  # Not 44100!
```

For that last problem it helps to review every format flag in the playback command:

```cmd
ffplay -f s16le -ar 32000 -ac 1 audio.pcm
```

- `-f s16le` declares the input as signed 16-bit little-endian PCM.
- `-ar 32000` gives the sample rate, 32000 Hz.
- `-ac 1` treats the audio as mono; stereo audio takes `-ac 2`.